**Collapsing one Claude Code skill and hiding another**

Take two skills, `legacy-context` and `deploy`. You want Claude to see the first as just a name with no description, and you want the second gone from Claude's skill list and from the suggestions that appear after typing `/`. Assign `"name-only"` to `legacy-context` and `"off"` to `deploy`. Both entries sit in Claude Code's settings.json under `skillOverrides`.

```json
{
  "skillOverrides": {
    "legacy-context": "name-only",
    "deploy": "off"
  }
}
```